Claude Opus 4.6 and Claude Sonnet 4.6 accept two values of `thinking.type` that matter in a Claude API migration. `"adaptive"` lets the model think when the request calls for it, and `"enabled"` selects extended thinking with a fixed `budget_tokens` budget. Since `"enabled"` still works on these two models, a project that has adopted adaptive thinking can roll back to its budget. Extended thinking is nonetheless deprecated on both. Either of these Python SDK arguments is valid with `claude-opus-4-6` or `claude-sonnet-4-6`:

```python
thinking={"type": "adaptive"}

thinking={"type": "enabled", "budget_tokens": 10000}  # deprecated
```